`~~project tracker` is the placeholder that Anthropic's product-management plugin, from the knowledge-work-plugins repository, uses for whichever project tracker the user connects. The plugin includes MCP servers for Linear, Asana, monday.com, ClickUp and Atlassian (Jira/Confluence) in this category. Shortcut and Basecamp are listed as other options, since any MCP server in the category works.